To get into a customer's running co-browsing session, a support worker types in the PIN that the customer received. Two things are checked on the backend, the PIN itself and the state of the session, before a JWT for the agent is handed back. What opens next is the desk iframe hosted by Zoom, unless the integration uses Bring Your Own PIN (BYOP) mode with a custom npm agent UI. The zoom-cobrowse-sdk skill gives this as the second half of the typical Zoom Cobrowse SDK production flow, performed by the agent role, `role_type=2`.